In sweep mode, the policy-monitor skill of the ai-governance-legal plugin (anthropics/claude-for-legal) gives Claude a list of items to extract from each AI Impact Assessment (AIA) it finds among the saved outputs. The list covers the approved use case, the AI system description, the deployment mode (assistive, augmentative or automated), the conditions imposed, the affected parties, the vendor used, and any disclosure requirements to affected individuals.